**`vimInsertModeRemaps` and Vim mode keys in Claude Code**

`vimInsertModeRemaps` is a Claude Code setting that was added in version 2.1.208 on July 14, 2026. It mapped two-key sequences typed in insert mode, such as `jj`, to Escape when vim mode was in use. A related change came in version 2.1.211 on July 15, 2026: `s` (substitute character) and `S` (substitute line) began working in NORMAL mode, matching vim's behavior.